**Q: Haiku and Sonnet: covered by Claude's client-side fallback or not? Exact IDs, please.**

Covered, for specific versions. Client-side fallback is the beta SDK middleware that retries a refused request on the models that you list. It supports `claude-haiku-5-5` in the Haiku family, and `claude-sonnet-5-6` and `claude-sonnet-5-5` in the Sonnet family.

The rest of the supported set is:

- Opus: `claude-opus-5-6`, `claude-opus-5-5` and `claude-opus-5`
- Fable: `claude-fable-5-2`, `claude-fable-5-1` and `claude-fable-5`
- Mythos: `claude-mythos-5-2`, `claude-mythos-5-1` and `claude-mythos-5`

That makes twelve models in total. Compare your IDs with the list version by version, because Haiku has a single supported entry, Sonnet has two, and the other families have three each.